Some Slack workspaces and channels store their own "on" value for Claude instead of inheriting the organization default. An organization that restricts Claude to approved channels therefore audits all of them after the default is off, and removes that stored `true` from every workspace and every unapproved channel. The value lives in the Claude Tag setting `enabled`, and sending `null` clears it. In Python, with the Enterprise-only Claude Tag API (beta) and an Enterprise Admin API key, a workspace is cleared by its `slws_` ID:

```python
client = anthropic.Anthropic()

workspace = client.beta.organization.claude_tag.slack_workspaces.update(
    "slws_011CZkZnWa7xPc3uJfZe5LgT",
    settings={"enabled": None},
)
```